A moderate-risk Class II device and a high-risk Class III device get different regulatory research in Anthropic's Clinical Trial Protocol skill (anthropics/healthcare). Class II starts on the 510(k) Research Track, and the De Novo Track is considered only when no predicate devices turn up. Class III leads to the PMA Research Track. The skill makes this choice after the device has been classified, in Step 2A.2, named Pathway Decision.